Each time a volunteer submits a shift-availability form, a food bank's scheduling assistant has Claude write fresh checking code, run it and report back. The developer sees nearly the same code generated again and again, and it costs tokens on every pass.

Bundling the check as a script in an Agent Skill removes that cost. A Skill is a directory of instructions and optional scripts; she saves the check as `validate_form.py` and mentions it in `SKILL.md`, the Skill's main instructions. When Claude runs the script through bash, its code never loads into the context window. Only the output consumes tokens, for example "Validation passed" or a specific error message. This is far more efficient than having Claude generate equivalent code during the task.

It works with supported models such as `claude-sonnet-5`. On the Messages API, the request must include the code execution tool.